**I've got a little cleanup function that filters each response before I store it for the next turn. It drops block types it doesn't recognize. Will that be a problem with the advisor?**

Yes, that filter needs to go, or at least stop trimming these responses. In a multi-turn conversation that uses the Claude API advisor tool (beta `advisor-tool-2026-03-01`), the next request's `messages` should carry the full previous `response.content`. That includes any `advisor_tool_result` blocks, which are the response blocks that hold the outcome of a consultation. In Python:

```python
messages.append({"role": "assistant", "content": response.content})
```

Leave the blocks in even when they are unreadable to you. An advisor such as Claude Opus 5.6 returns its payload under `encrypted_content`, which you cannot read and can only replay.